How Java code reads the input of a Claude API tool call depends on whether the block is beta. On the beta side, `.input(MyInput.class)` is available on `BetaToolUseBlock`. On the non-beta side, the Java SDK call is `._input().convert(Map.class)` for a map or `._input().convert(MyInput.class)` for a typed object, with `MyInput` declared as a record or given `@JsonProperty` on its fields. That underscore form is needed because `.input()` is absent from both `ToolUseBlock` and `ServerToolUseBlock`.